After an acquisition, a furniture e-commerce company operates two Claude organizations. A developer copies the script that caps the chatbot workspace from the first organization to the second, hardcoded `rlt_` identifier included.

That identifier shouldn't be carried over. In the Rate Limits API, the `rate_limit_id` in `POST /v1/organizations/workspaces/{workspace_id}/rate_limits/{rate_limit_id}` names a rate limit group, and these IDs differ among organizations. The script has to look the ID up separately in every organization it manages.

Two lookups supply it. The organization rate limits endpoint returns it as the `id` of the group's entry, and the workspace list endpoint returns it as the entry's `rate_limit_id` field. A value such as `rlt_01NwFawrTvAijwqn8AjKVBPS` from either place goes into the path. All of these calls use Admin API credentials.